About 15 actions is the dividing line for carving a Model Context Protocol (MCP) server into tools. Below that count, each action gets its own tool. A server with dozens to hundreds of actions, for example one wrapping a large API surface, should use the search + execute pattern instead. The rule, and the question about action count that leads to it, appear in the `build-mcp-server` skill of the mcp-server-dev plugin in Anthropic's claude-plugins-official repository.